An online tutoring service wants a dashboard that shows why Claude declines some student prompts. The current approach guesses the cause by scanning prompts for keywords.

The Claude Messages API reports the cause directly. When `stop_reason` is `refusal`, meaning Claude declined to respond, the response's `stop_details` object identifies the policy category that triggered it. The service can log that object and group refusals by category. For every other stop reason, `stop_details` is `null`, so the logging code has to allow for an empty value.

One exception affects how the check is written. If a request enables Resumable Messages, a beta feature that lets one turn span several requests, every response has `stop_details`, and its `type` repeats `stop_reason`. A populated `stop_details` then no longer implies a refusal. Testing whether `stop_reason` equals `refusal` before reading the category works in both situations.